**Where a deleted MCP feature is still documented**

Marco supports an older Model Context Protocol (MCP) integration for a hospitality client. He searches the `draft` specification for a message type that his code uses and finds nothing, although he remembers reading its definition.

The MCP feature lifecycle policy calls this state Removed. A Removed feature has been deleted from `draft` and will be absent from the next Current revision of the specification. Its description is not lost: it remains documented in the Final revision in which it last appeared, and Marco can read the definition there while he maintains the older integration.

The constraint applies when he upgrades. An implementation that targets that next Current revision must not depend on the Removed feature, so Marco has to take the dependency out of his code before he targets that revision.